**Q: In the Zoom Meeting SDK for Windows, I assume raw frames start arriving as soon as I create a renderer and subscribe to a participant?**

They don't. You must call `IMeetingRecordingController::StartRawRecording()` before frames flow. That requirement appears in the Meeting SDK (Windows) skill of the partner-built Zoom plugin (anthropics/knowledge-work-plugins), which lists these other key APIs for the self-rendered approach, where your app draws raw frames itself:

- `createRenderer()` creates a renderer for one participant.
- `IZoomSDKRenderer::setRawDataResolution()` sets the quality.
- `IZoomSDKRenderer::subscribe(userId)` binds the renderer to a participant.
- `IZoomSDKRendererDelegate::onRawDataFrameReceived(YUVRawDataI420*)` is the frame callback.
- `IZoomSDKRendererDelegate::onRawDataStatusChanged(RawDataStatus)` reports status changes.